`meeting_audio_interface.h` is the Zoom Windows SDK header that defines the `AudioType` enum, and it has to be included before `meeting_participants_ctrl_interface.h`. That ordering is the remedy that the Windows build-errors guide in the Zoom plugin for Claude gives for the undefined `AudioType` error:

```cpp
// Correct order
#include <meeting_service_components/meeting_audio_interface.h>      // FIRST
#include <meeting_service_components/meeting_participants_ctrl_interface.h>  // SECOND
```

Swapping the two lines, so that the participants header comes first, will fail to compile according to the guide.